Ines manages a small travel agency and is sketching, for a contractor, how her itinerary assistant should behave. A customer asks for three days in Lisbon, reads the plan, then says to swap the second day for something outdoors. She wants to write down the steps in the right order so the second request makes sense to Claude.

The Anthropic API stores no conversation history, so a multi-turn conversation follows this flow:

1. Send the initial user message, the Lisbon request, to Claude.
2. Add Claude's response to the message list as an assistant message.
3. Add the follow-up about the second day as another user message.
4. Send the entire conversation history to Claude.

Step two puts the plan itself into the history, so Claude can see which second day the customer wants changed.